**We pushed a new prompt to our Claude Managed Agents triage agent and billing tickets are now going to the wrong team. What's the quickest way back? Do we redeploy with the old text?**

No deploy is needed, and you don't have to re-enter the old prompt. Versions in Claude Managed Agents are immutable and live on the server, so version 1 still exists under the same agent ID. Have your callers pass the older number when they create sessions. In the Python SDK:

```python
session = client.beta.sessions.create(
    agent={"type": "agent", "id": AGENT_ID, "version": 1},
    environment_id=ENV_ID,
)
```

`AGENT_ID` is unchanged, and `ENV_ID` is your Environment's ID. Version 2 also stays on the server, so you can keep iterating on it while production runs on version 1.